**A hard-to-reverse step that Claude Code leaves to you**

Once a cloud account or project is linked to the organization that holds your user profiles (used to attribute Claude requests to end customers), you have no way to unlink it yourself. Choose that organization with care beforehand. Claude Code can help with the code side by placing each user profile ID where the platform expects it, but it won't link accounts, projects or organizations. The Claude Code subcommand for this coding work is `/claude-api user-profiles`.